Tile and paint quantities in a home-renovation app are worked out through the Claude API, and the developer would like to try lower effort without building a large test harness. A minimal eval is the cheapest thing that clears a tradeoff lever such as effort, budgets or model choice.

He collects about 20-30 real requests, pulled from production logs or written by hand, and freezes them so that every configuration runs the identical set. Before running anything he estimates the spend as inputs × configs × baseline cost per task. With 24 requests, three configurations and an example baseline of $0.05 per task, that is $3.60.

An effort sweep costs more than one pass, because it is several configurations at several trials each. This is real API spend, so the total needs approval first.